**An admin's work log: enrolling in EFS with both a BAA and Legacy ZDR**

Goal: get Enterprise Frontier Safeguards (EFS, beta) on Claude Platform on AWS.

**Monday.** I checked our agreements. We hold a Business Associate Agreement (BAA) with Anthropic and a Legacy Zero Data Retention (ZDR) arrangement. The BAA alone wouldn't keep us from EFS on this platform. With both in place, EFS belongs in a new organization. I noted that nobody should confirm our current organization as free of protected health information (PHI), in the Verification Portal or through the account team.

**Tuesday.** The new organization is ready, with HIPAA readiness off. That matters because an organization with HIPAA readiness turned on can't get EFS.

**Wednesday.** I went to the Programs page (https://platform.claude.com/settings/programs) to click **Accept terms** on the **Enterprise Frontier Safeguards** card. The button was missing, so I clicked **Open Verification Portal** on the same page. The portal's card read **View**, meaning our company had already applied. The application's page had no **Finish setup** button, so the next step was to wait for the decision.

**The following Monday.** **Finish setup** appeared, and clicking it led to the terms. The portal had me confirm the program requirements, which it can do before acceptance. I clicked **Accept terms**.

**Tuesday.** Acceptance is one of two conditions for access. The other is Anthropic's record that the organization doesn't process PHI. The portal asked about PHI, so I followed its prompts for the new organization. Without that prompt, I would have asked the account team to add the record. The record rules out HIPAA readiness for this organization.

**Fallback.** If the portal won't open, or access is missing for no clear reason, contact the Anthropic account team or support.